An administrator has confirmed to Aiko, a mobile team lead, that the company's Claude Code managed settings list `hooks` in `strictPluginOnlyCustomization`. Her team's project skill declares `hooks` in its frontmatter, so it lost its `allowed-tools` pre-approval, and teammates now approve each tool call by hand. Apart from certain exempt skills, that is what this setting does to personal and project skills.

She has two ways to fix it. The simpler one is to delete `hooks` from the skill's frontmatter. This costs nothing in practice, because those hooks do not run under that setting, and removing them restores the pre-approval.

If the team depends on the hooks, Aiko should move the skill into a plugin and install that plugin from a marketplace.